The GLG plugin for Claude supports three activities, according to its Claude marketplace listing. Users can search thousands of expert transcripts, they can explore insights across industries, and they can review content from their own research calls. The listing says that all three happen without the user leaving their workflow, since GLG's expert network is accessed directly in Claude.